**Finding guidance on JWT authentication for the Zoom Windows SDK**

A developer who needs to authenticate a Windows app with Zoom's SDK by means of a JWT, or JSON Web Token, can find the procedure in a guide named "Authentication Flow Pattern". It belongs to the `meeting-sdk` skill of a Claude plugin whose job is to help plan, build and debug integrations with Zoom. This is the Zoom plugin, and it lives in the `partner-built/zoom-plugin` directory of the GitHub repository `anthropics/knowledge-work-plugins`.